**Where do refusals show up in Claude API batch results? I expected them among the errored entries.**

They're among the succeeded ones. A batch request that gets refused has `result.type: "succeeded"`, in line with a refusal being a 200 response outside a batch. The sign is inside the message, which has `stop_reason: "refusal"`.

When you process results, test `stop_reason` on every succeeded message before using its content. You can reuse your non-batch refusal handler, because the message carries the same `stop_details` object, including `category` for code to branch on and `explanation` for display. Both can be `null` if no named category applies.